**Lecture notes: what transfers from the advisor measurements**

The advisor tool in the Claude Messages API (`advisor_20260301`, in beta) lets an executor model obtain guidance from a more capable advisor model. Anthropic measured the tool's `max_tokens` cap on a hard reasoning benchmark, with 40 samples for each configuration.

| Cap | Mean advisor output tokens | Reduction | Truncated calls |
| --- | --- | --- | --- |
| unset | ~4,200 to 5,900 | none | n/a |
| 2048 | ~630 to 840 | ~7x | ~0% |
| 1024 | ~370 to 480 | ~10x | ~10% |

**The mechanism transfers.** Mean output sits far below each cap, which plain truncation would not produce. With a cap set, the server tells the advisor how many tokens remain, and the advisor writes to fit.

**The starting value transfers.** Begin at `max_tokens: 2048`, where no quality degradation was detectable. The extra saving at 1024 came with roughly one truncated call in ten.

**The absolute counts do not.** Hard reasoning elicits long advice, whereas lighter workloads typically yield 1,400 to 1,800 tokens uncapped. Read the table for the savings ratio, and do not treat its first row as a universal baseline.

**The accuracy result is provisional.** Differences among all configurations fell within noise at this sample size, so each team has to validate the cap on its own tasks.

**Call frequency is a separate variable.** The table describes output per call. At lower effort, an executor can consult the advisor less often, so the same validation should compare effort levels on the models actually deployed, with the advisor present and with it absent.